# Design note: a policy preview panel in a Windows host app using `resolveSettings()`

**Context.** Our desktop app embeds the TypeScript Agent SDK on native Windows and shows a panel of the Claude Code settings that policy contributes. The panel calls `resolveSettings()`, an alpha function that merges settings without spawning the Claude CLI.

**Decision 1: leave out filesystem settings.** We pass `settingSources: []`, which skips the user, project and local sources. The default would load all of them. Endpoint-managed policy still loads, because it doesn't depend on this option.

**Decision 2: pass our own policy.** As the embedding host, we supply policy-tier settings through `managedSettings`. It follows the same rules as `managedSettings` in `Options`, apart from the `policyHelper` exception described below.

**Decision 3: read the registry ourselves.** `readRegistryPolicy` needs Agent SDK v0.3.345 or later. It is a synchronous function that returns the string stored in the policy registry value named `Settings` for each hive, with `null` for a hive that has no value. Supplying it keeps the SDK from starting `reg.exe`. The SDK still starts `reg.exe` if our function returns `undefined` or throws.

```typescript
import { resolveSettings } from "@anthropic-ai/claude-agent-sdk";

// hostPolicy and readSettingsValue are defined by our app.
const snapshot = await resolveSettings({
  settingSources: [],
  managedSettings: hostPolicy,
  readRegistryPolicy: () => ({
    hklm: readSettingsValue("HKLM"), // string | null
    hkcu: readSettingsValue("HKCU")  // string | null
  })
});
```

**Known gap.** `resolveSettings()` reads MDM sources such as Windows HKLM/HKCU and the macOS plist, but it doesn't run the `policyHelper` subprocess that an administrator may configure. The snapshot can consequently list settings that a live `query()` session drops, so the panel is labeled as a preview.